**Passing values into SQL sent through the Snowflake SQL API**

To parameterize a statement in the Snowflake SQL API v2, write a positional `?` wherever a value belongs, since the API accepts neither named placeholders nor numeric ones such as `:1`. Then list the values, all as strings, under keys counted from `"1"` that match the question marks in order, each with a `type` for coercion. That list is the `bindings` object:

```json
{
  "statement": "SELECT ...",
  "bindings": { "1": {"type": "TEXT", "value": "abc"} }
}
```

According to the snowflake-api skill in Anthropic's claude-tag-plugins repository, this mechanism is unavailable when one request carries several statements.